Year-to-date totals appear beside the quarterly figures in the reports that Claude Haiku 5.5 extracted from images of Apple's fiscal 2023 statements. For Q3, the extra tables span the nine months ended July 1, 2023 and the matching prior-year period; for Q4, they set the twelve months of fiscal 2023 against fiscal 2022. Both reports belong to the sample output of "Using Haiku as a sub-agent", a Claude Cookbook recipe in which each sub-agent processes one quarter's PDF.